**My understanding is that the feedback app in the "Building with Claude on Google Cloud" session was supposed to use more than the model alone, with subagents, MCP servers and custom skills in the mix. Correct?**

Yes, that matches how the session was described for Code w/ Claude 2026 San Francisco, Anthropic's developer conference. The plan was to build the feedback app using Claude and Google Cloud alongside three other pieces: subagents, MCP servers, and custom skills. Ivan Nardini of Google Cloud was the speaker for this May 6, 2026 session, which was billed as a thirty-minute live build of an app spanning five roles and the full software lifecycle.